**Q: How big can the lists in a Claude Tag domain entry's `match` get? I have 150 path regexes to load, and some are long.**

One list can't hold that many. The Claude Tag API (beta, Claude Enterprise organizations only) applies two size limits to `match`, the object that selects which requests a domain entry covers:

- Each list in `match`, such as `path_patterns`, `methods`, or `ports`, must have 1–100 items.
- Each path pattern, an RE2 regular expression, must be 1–1,024 bytes.

The pattern limit is measured in bytes. Both ranges start at 1, so an empty list or an empty pattern is also out of bounds. A request that violates either limit returns `400` with no error code, so check these sizes yourself when a `400` arrives without one.